**Which code do I need to read before writing an eval for a Claude feature that someone else built?**

Read the entry point of the flow you're measuring. That is whichever function, endpoint or script accepts a user input and produces the output you care about. It defines what "the app" means for this eval, so agree on it early.

Read enough of it to answer five questions:

- Which model does it call?
- Which provider does it go through (first-party Anthropic API, Claude Platform on AWS, Amazon Bedrock, Vertex AI or Foundry)?
- What is the system prompt?
- What tools does the model have?
- What form does the output take: text, JSON, a tool trajectory or a file?